**Q: Which phrases trigger the probe-sdk skill in the Zoom plugin for Claude?**

The skill, a reference for Zoom Probe SDK preflight diagnostics in Anthropic's knowledge-work-plugins repository, lists nine triggers in its frontmatter:

```yaml
triggers:
  - "probe sdk"
  - "zoom probe"
  - "@zoom/probesdk"
  - "media diagnostics"
  - "network diagnostic"
  - "preflight check"
  - "diagnose audio video"
  - "browser compatibility diagnostics"
  - "diagnostic report"
```

The first three refer to the SDK by name. The other six describe the task, so phrases such as "preflight check" and "diagnostic report" are triggers even though they do not mention the Probe SDK at all.